**Q: I've always assumed that a modernized application needs more resources and costs more to run than the old one it replaced. Is that what Anthropic's Code Modernization Playbook says?**

It says the opposite. Anthropic's Code Modernization Playbook states that organizations using modern programming languages, frameworks and architectures build applications that handle increased workloads more efficiently than their legacy counterparts. It adds that they often do so with fewer resources and lower operational costs. Note the word "often": the playbook presents the savings in resources and operating cost as a frequent outcome, not a guarantee for every application. It counts this efficiency among the speed and scale benefits of code modernization.